**Whose words does the server treat as "what the user wants" under `auto` permissions in Claude Managed Agents? Curious how this plays out once work is delegated.**

Yours, as sent in `user.message` events. Under the `auto` policy, those events can lead the server to allow a tool call that it would otherwise deny. Delegation doesn't create a second source of intent, though. Each subagent in a multiagent session works in its own session thread, and nothing in that thread counts as your intent. Your client posts no messages there, and the messages that the primary thread's agent sends the subagent don't count. For instance, a delegated task that reads "go ahead and run the migration" isn't treated as your intent. Managed Agents is in beta and requires the `managed-agents-2026-04-01` header.